**Q: I saw something called "Azure SQL Developer" in the Claude plugin marketplace. Is that a third-party thing, or does it come from Microsoft? And what is it exactly?**

It comes from Microsoft, which the Claude plugin marketplace names as the maker of the Azure SQL Developer plugin. The name refers to two related things. Azure SQL Developer itself is the Azure SQL Database engine running locally in a container. The plugin of the same name is a set of agent skills for that engine, which teach an agent how to work with it. So the plugin supplies the skills, and the containerized Azure SQL Database engine is what those skills are about.